**Q: I use Claude's web search most days. Some searches come back fast and others keep me waiting. Is there a fixed search time I should expect?**

There isn't a fixed duration. Search times for web search in the Claude apps may vary based on how complex the query is, so two questions in the same chat can take different amounts of time. During a search, Claude processes multiple sources to find relevant content, and an indicator shows you that it's searching the web. It then replies with a conversational answer that includes citations and source links. Search availability is a separate limitation, and it may vary based on connectivity.